To stop Claude from using a credential in a Claude Tag Bundle, send its `apc_` ID with the Bundle's `capp_` ID, provided the credential isn't read-only. The ID of what was removed comes back as `BundleCredentialID` in C# and Go, `bundleCredentialID` in PHP, `bundleCredentialId` in Java, and `bundle_credential_id` in Python. The Python call is the credentials `delete` method of the Claude Tag API, a Claude Enterprise-only beta:

```python
client = anthropic.Anthropic()

deleted = client.beta.organization.claude_tag.bundles.credentials.delete(
    "apc_01SvpyRQK3nN6eH9uhRA7n1q",
    bundle_id="capp_011CZkZjLP1cWxj5EtMmdgbq",
)
print(deleted.bundle_credential_id)
```